What an agent figures out in one session can disappear before the next begins, and carrying everything forward in the context window is a poor fix for long-running work. Files that outlive the session solve both problems: Claude saves what it learns, reads it again later, and keeps the rest out of the active context. On the Claude API, Claude 4 and later models get such persistent files through the memory tool, whose file operations the application executes.